**Watching one conversation strand live on Amazon Bedrock**

Priya builds an internal tool for an insurance team that runs Claude Managed Agents (beta) on Amazon Bedrock. One of her sessions contains several threads, and her dashboard has a panel devoted to just one of them. She wants that panel to update as things happen, without a refresh button.

The Stream Session Thread Events endpoint of the Claude API fits this need. It streams the events of a single thread in a session as server-sent events, meaning the server pushes events over the HTTP response to one request. The request is a `GET`:

```http
GET /anthropic/v1/sessions/{session_id}/threads/{thread_id}/stream
```

Priya fills in the session's ID and the thread's ID, sends the request to `https://bedrock.$AWS_REGION.amazonaws.com` with AWS SigV4 signing, and draws each event in the panel as it arrives.